Creating, renaming or deleting a group in a Claude Enterprise (claude.ai) organization through the Admin API uses `POST` or `DELETE`, so the Enterprise Admin API key making the call must hold the `write:rbac_groups` scope. When a script only looks at groups, for instance with `GET /v1/organizations/rbac_groups`, the matching scope is `read:rbac_groups`.